To work out why certain stories end abruptly, the developer of an interactive-fiction app has been scanning the agent's last paragraph for apologetic phrases. Claude Managed Agents (beta) reports the cause directly, so the text matching can go.

In the Rust SDK, the `SessionStatusIdle` event, which signals on the stream that a session has gone idle, has an optional `stop_details` field. It is present when the session stopped early, and `details.kind()` gives the cause, such as a refusal. Because the field is optional, it is read with `if let Some`. The check sits next to the `stop_reason` test that decides whether the loop exits:

```rust
// Event = BetaManagedAgentsStreamSessionEvents
Event::SessionStatusIdle(idle) => {
    if let Some(details) = &idle.stop_details {
        eprintln!("Stopped early: {}", details.kind());
    }
    if idle.stop_reason.kind() != "requires_action" {
        break;
    }
}
```

An idle event whose stop reason is `requires_action` leaves the loop reading.